Developers at an insurance company have asked their tooling lead to let them move to the newest Claude Code release. She holds them on a tested version with `requiredMaximumVersion`, since all their traffic passes through the company's LLM gateway, and she wonders whether she can simply raise the number this afternoon.

Two checks come first. She reads the changelog entry for the new Claude Code release, and she runs that release against the gateway before developers receive it. The reason is that an upgrade can shift behavior for everyone behind the gateway without any change to the gateway's own configuration. Only after both steps does she raise the pin. The same order applies to an organization that pins with `DISABLE_UPDATES` because it ships Claude Code through a channel of its own.